**Rather than editing anything, I splice a short reminder message into the middle of the history. Existing messages stay untouched, so Claude's thinking blocks survive, right?**

They don't. On a model with preserved thinking, such as Claude Opus 5.6, the Claude API runs a prefix check: it compares everything before each thinking block (`system`, `tools`, and earlier messages) with what was there when Claude produced the block. Inserting a message counts as a change, just like altering, moving, or deleting one, and the message's role makes no difference. The bar is low elsewhere too: one reworded word in a tool description counts, and so does editing text that sits before a thinking block within that block's own message. Put the reminder in a new message at the end and leave it there.